Two engineers at a furniture retailer disagree about their room-planning assistant. Both want Claude to condense long design chats when a shopper saves a project. One says Microsoft Foundry offers 17 models for this, and the other counts only 7.

Each of them is right about a different hosting option. The feature is on-demand compaction, in which a Messages API request with `"compaction": {"type": "summarize"}` returns a signed summary block that stands in for earlier messages. Its beta has two model lists on Microsoft Foundry. Microsoft Foundry (hosted on Anthropic) supports 17 models, and Microsoft Foundry (hosted on Azure) supports 7.

Their first step is to confirm which hosting their deployment uses, then choose from that list. Claude Sonnet 5.6 appears on both, while Claude Opus 5.6 appears only on the Anthropic-hosted list. Either way, requests need the `compact-2026-09-04` beta header.